**Q: My understanding is that Claude Agent SDK hooks are just a yes/no gate on tool calls. I need to redirect file paths and have a person sign off on database writes, so I assume hooks are the wrong tool?**

They are the right tool, because hooks do more than allow or block. A hook is a callback function that runs your code when an agent event occurs, and in the Claude Agent SDK it can transform inputs and outputs. Redirecting file paths is one example of that, and injecting credentials is another. Hooks can also require human approval for sensitive actions, such as database writes or API calls. Both of your needs, the path redirection and the sign-off, fall within what hooks can do.